Claude Haiku 4.5 has one thinking option on Claude Platform: extended thinking, the deprecated `"enabled"` type with a fixed `budget_tokens` budget. It supports neither adaptive thinking nor effort. Claude Opus 4.5 also lacks adaptive thinking and also accepts extended thinking, but it differs on effort, which it supports together with the thinking budget. Effort is therefore the one control that separates these two models.